An escape-room franchise runs its hint-giving agent in two workspaces, one per region, from a single repository. Applying with the second region's credentials gets refused.

By default, `ant apply`, the `ant` CLI command that manages Claude API resources from files, finds its lockfile by searching upward from the current directory. The lockfile records resource IDs along with one organization and one workspace. Here the search found the first region's file, and `ant apply` refuses a lockfile whose organization or workspace doesn't match the credentials.

The project needs one lockfile for each organization or workspace, and `--lock-file <path>` selects one instead of searching:

```bash
# with the north workspace's credentials
ant apply --lock-file north-lock.json .

# with the south workspace's credentials
ant apply --lock-file south-lock.json .
```

Both files get committed, so later runs update the same resources in each workspace.